**Are web search and web fetch a package deal in Claude Managed Agents? My agent's only task is looking up information online.**

They are separate switches. In the toolset `agent_toolset_20260401`, `web_fetch` and `web_search` each have their own entry in `configs` with an `enabled` flag. A job whose description requires the web is the case where `enabled: true` is appropriate, and you can turn on just the tool it needs. In Ruby:

```ruby
{
  type: "agent_toolset_20260401",
  default_config: {permission_policy: {type: "auto"}},
  configs: [
    {name: "web_fetch", enabled: false},
    {name: "web_search", enabled: true}
  ]
}
```

For any other job, leave both at `false`. That includes general-purpose and open-ended agents, where web access might seem handy. If you build such an agent for someone else, keep the tools off and tell them how to switch them on.